**The Adobe for creativity connector for Claude**

Adobe for creativity is a connector, a link between Claude and outside software, that offers more than 50 tools across Creative Cloud apps. Photoshop, Premiere, and Express are among the apps it includes. Anthropic announced it in the Claude changelog together with other new creative-tool connectors, such as those for Blender, Affinity by Canva, and Splice.